Context usage was a feature of the Claude Science desktop app, which has closed. In Claude Science in Claude, the alternative is **Compacted conversation**. After Claude summarizes earlier messages in a long chat, select **Compacted conversation** and you can see how full the context window is.